Plugins in Claude Cowork are installed from Customize → Plugins. The Claude Academy course "Introduction to Claude Cowork" recommends a specific first exercise: go to that location, install the plugin closest to one's own role, and run it against the current week's version of one's work. The trial therefore uses the person's actual current material.